**Which client and which call give me the session tool runner for Claude Managed Agents? Python.**

Use the async client, `AsyncAnthropic`. Call `tool_runner()` on `client.beta.sessions.events` with the session ID and your tool functions, then run it with `until_done()`:

```python
from anthropic import AsyncAnthropic, beta_async_tool

@beta_async_tool
async def run_tests(test_path: str) -> str:
    return "All 42 tests passed."

client = AsyncAnthropic()
runner = client.beta.sessions.events.tool_runner(session.id, tools=[run_tests], max_idle=None)
```

The session tool runner is the SDK helper that executes allowed custom tool calls, sends their results and reconnects. Since it neither sends confirmations nor shows the agent's messages, start `runner.until_done()` as a task next to your own event loop, for example with `group.create_task(runner.until_done())` in an `asyncio.TaskGroup` (Python 3.11+). Install the latest SDK, because an older runner can run a denied call.